# Review comments on a draft rollout guide: Claude for Microsoft 365 behind an LLM gateway

An IT team drafted internal notes for staff who will use the Claude add-in in Excel, PowerPoint, Word and Outlook through the company's LLM gateway. Three lines need correction.

**Draft line:** "Gateway URL: `http://llm-gateway.example.com`"

The field takes the HTTPS base URL of the LLM proxy, so this should read `https://llm-gateway.example.com`. Staff enter it together with the API token that IT provides.

**Draft line:** "Our gateway reads bearer tokens, which the add-in sends out of the box."

The default is different. Unless told otherwise, the add-in puts the token in the `x-api-key` header on every request. For a bearer token, the admin sets this in the add-in's manifest:

```
gateway_auth_header: authorization
```

Requests then carry this header instead:

```
Authorization: Bearer <token>
```

**Draft line:** "After sign-in, the add-in talks to Bedrock itself."

This describes a direct connection, not the gateway path. With a gateway, every request travels from the add-in to the gateway, which forwards it to the configured provider. On Bedrock direct, Vertex AI direct and Foundry direct, the add-in instead reads the admin-provisioned configuration, authenticates with the identity provider and calls the model provider without an intermediary gateway. The team has chosen the gateway path, so the line should say that the gateway forwards requests to Bedrock.

**Suggested addition:** tell staff what success looks like. When they connect, the add-in checks the connection by sending a test request to the gateway, and it shows the main add-in experience if that request succeeds.